**Where do I look up my Anthropic org ID, and how does Terraform get it?** *First day with this, so small steps please.*

You can find it in two places: on the Organization settings page in the Claude Console, or in what `ant auth status` prints when you run that `ant` CLI command.

To hand it to the Anthropic Terraform provider (in beta), declare a variable and use it in the provider block:

```hcl
variable "organization_id" {
  type = string
}

provider "anthropic" {
  organization_id = var.organization_id
}
```

Next, export the value as `TF_VAR_organization_id`, replacing the zeros with your own ID. Do this before the Terraform commands:

```bash
export TF_VAR_organization_id="00000000-0000-0000-0000-000000000000"

terraform init
terraform plan
terraform apply
```